An investigation of failing CI tests can end early once the timeline of changes accounts for the symptom. Until then it follows a fixed order: establish how wide the failure is, list what changed before the failure rate moved, check whether tests are being silently skipped, and read the full log of one representative failure. These four steps are the First checks in the worked-example test-failures reference of Anthropic's On-Call Kit, a file labeled as fictional content.